**Q: Reviewing a pull request that points the Anthropic Terraform provider at Claude Managed Agents on Amazon Bedrock. The author set only `platform` and a region. Is that complete?**

One required argument is missing: `aws_account_id`. For Claude Managed Agents on Amazon Bedrock, the provider block must carry `platform = "bedrock"`, `aws_region` and `aws_account_id`:

```hcl
provider "anthropic" {
  platform       = "bedrock"
  aws_region     = "us-east-1"
  aws_account_id = "123456789012"
}
```

While you're in the review, look at the region value too. It has to be one of the AWS regions where Claude Managed Agents is available, so a region copied from an unrelated stack may not qualify. A fourth argument, `workspace_id`, names the Amazon Bedrock project, and the author is free to leave that one out.